An on-call engineer suspects that a connection to an MCP server will stop working soon. He wants to know when the stored OAuth access token runs out and whether the credential can renew it.

In the Anthropic Terraform provider (public beta), the `anthropic_beta_vault_credential` data source reads a credential stored in a vault, and its `auth.mcp_oauth` block has three read-only attributes. `expires_at` gives the time the credential's access token expires, in RFC 3339, and is absent if the expiry isn't known. `refresh` holds the refresh token configuration, if the credential supports token refresh. `mcp_server_url`, a String marked Sensitive, is the URL of the MCP server the credential authenticates against.

```hcl
output "token_expires_at" {
  value = data.anthropic_beta_vault_credential.mcp.auth.mcp_oauth.expires_at
}
```

An absent `expires_at` means that the expiry is unknown, so he shouldn't read it as proof that the token never expires.